**"outside the scope of this re-review and not posted"**

This phrase closes a sentence that Claude Code Review can include in the review body on a GitHub pull request. It appears in a later review that started on its own, such as after a push, and the sentence counts findings on code that hasn't changed since the last review. Claude left those findings out because the re-review focuses on what changed. Commenting `@claude review` gets a review that reports them.